**I'm new to workload identity federation and setting up a rule for GitHub Actions. Can my match conditions be loose, or do I have to name my organization somehow?**

You have to pin it down. In the Claude API, federation rules on well-known shared issuers must constrain tenant identity, meaning the rule's `match` has to identify which tenant of that issuer it trusts. The issuers covered are GitHub Actions, GitLab, Buildkite, Terraform Cloud and Google. Any one of three approaches satisfies the requirement:

- an identity-bearing claim;
- a tenant-pinning subject prefix, for example `repo:YOUR_ORG/...`;
- a CEL condition that references one of those identity claims, for example `claims.repository_owner`.

The Update Federation Rule endpoint checks this again on every update to such a rule.